Not every agent in a Claude Managed Agents workflow run (beta) has to be one that you listed ahead of time. The workflow, a program the session's agent writes to run many agents, can use agents from your `predefined_agents` list (Java and PHP: `predefinedAgents`; C# and Go: `PredefinedAgents`), or it can define an agent on its own. An agent defined by the program is called an inline agent. Whichever its origin, the agent receives a prompt the program wrote and works in a session thread of its own.